**Q: I'm new to this and only want a shared counter and an on/off switch that everyone in the meeting sees. I'm hoping I can skip running a server to sync them. Is that realistic?**

Yes. According to the Collaborative Apps guide in the Zoom plugin from Anthropic's knowledge-work-plugins repository, SDK messaging needs no server for state sync. It is the simplest of the guide's three synchronization patterns and is rated low complexity. The app calls `connect()` on the Zoom SDK and then sends changes with `postMessage()`. The guide recommends it for simple state, naming counters and toggles, which matches your case. For polls, games or dashboards it points instead to a server relay, and for text editors or whiteboards to CRDT (conflict-free) sync.